**How to Work Through the Adversity Response Planning Workflow**

The Adversity Response Planning skill in Anthropic's Bio-Research plugin organizes crisis preparation into four phases: Anticipate Failure Modes, Upgrade Opportunities, The Ensemble View, and Historical Examples. The steps below follow them in order.

**Step 1. List what could go wrong.** Write out likely adversity scenarios in five categories: technical failures (the method doesn't work, the signal is too low), biological surprises (the system behaves unexpectedly), competition (someone scoops you), resource issues (funding, equipment, access) and timeline pressures. Rate each for likelihood (Low/Medium/High), impact if it happens (Low/Medium/High) and when it might surface (early/mid/late).

**Step 2. Look for upgrades.** Take every failure mode rated high in likelihood or high in impact and ask two questions. How could you fix it and also make the project better, instead of merely getting it working? What skill, whether computational, technical or conceptual, would you develop by solving it?

**Step 3. Map the ensemble.** The skill argues that you are choosing an ensemble, a family of possible projects that share core elements, and not a single path. It supplies this template:

```
Core Theme: [What stays constant]

Path 1: [Original plan]
Path 2: [If assumption A fails]
Path 3: [If technical barrier B encountered]
Path 4: [If scooped on C]

All paths lead to impactful results, just different ones
```

Seen this way, a setback is not failure. It reveals which path in the ensemble you are actually on.

**Step 4. Review the historical examples.** The final phase presents past projects that changed direction after a crisis.